# Troubleshooting: Get Review Notice returns 404

**Applies to:** the beta Claude API endpoint `GET /v1/compliance/review/notices/{notice_id}`, which reads one compliance review notice (a message from Anthropic to an organization).

**Symptom.** A request for a notice comes back with status 404, although someone on the team believes the notice exists.

**What the status means.** This endpoint gives the same 404 in two situations. In the first, no notice with that ID exists. In the second, the notice is one that the calling API key can't list. The response offers no way to tell these apart, so a 404 is no proof that the notice is absent.

**Check the ID.** The only path parameter is `notice_id`, a string of the form `rvn_...`. Confirm that the value in the URL begins with `rvn_` and was copied in full. If the URL is built from a shell variable such as `$NOTICE_ID`, print the variable and confirm that it holds what you expect.

**Check the key.** The endpoint can be called by an Admin API key carrying the `read:compliance_review_cases` scope. Confirm which key the request really sent, and whether this notice is among the ones that key can list.

**What to report.** When neither check settles the matter, describe the result accurately: "this key received a 404 for this notice ID." Writing "the notice doesn't exist" claims more than the Get Review Notice response shows.